`metadata` is an optional argument of the `anthropic_beta_vault` resource in the Anthropic Terraform provider (public beta). Its type is Map of String, and it attaches arbitrary key-value metadata to the vault, a store of credentials that agents use during sessions. The map holds at most 16 pairs. A key can be up to 64 characters, and a value can be up to 512 characters.

```terraform
metadata = { environment = "production" }
```